Dele teaches himself web development in the evenings with Claude Code in VS Code. When a step went wrong, he often couldn't tell whether an edit had failed, been blocked or never started. He also approved commands without knowing why he was being asked.

The new look of Claude Code in VS Code addressed this in version 2.1.334 (December 1, 2026). Failed slash commands, edits, reads and MCP calls, blocked tool calls and crashes began saying plainly what went wrong. Steps that never ran said so, which separates a failure from something that wasn't attempted.

The same release improved the permission cards that ask for approval of a command: many began saying why a command couldn't be checked or needed care. Not every card carried such a reason. Both changes were specific to the new look, so Dele needs to be using it to see them.